A developer building a recipe planning agent runs dozens of throwaway test sessions a day. She assumes that their conversations vanish once a run finishes, and has written no cleanup step.

Claude Managed Agents (beta) works differently. A session is a stateful resource, and its transcript stays until you delete it. Her test transcripts will persist until she removes them, so her test routine should include deletion if she wants them gone.

This matches the product's data handling status. Managed Agents is not eligible for zero data retention (ZDR). There is one exception: self-hosted Managed Agents under Legacy ZDR. Outside that case, the status is "not eligible." When she writes her project's architecture notes, she can record both points: Managed Agents is outside ZDR apart from that exception, and removing transcripts is an action that she takes herself.